**Q: Which models are allowed to advise Claude Mythos 5.2? I assumed any recent Claude model would do.**

Only two are allowed. With the advisor tool, which is in beta, the executor is the main model of the request and the advisor is a second model named by its own `model` setting. When Claude Mythos 5.2 is the executor, that advisor `model` must be `claude-mythos-5-2` or `claude-fable-5-2`.

So an advisor carried over from a Claude Mythos 5 setup needs updating when you switch the executor to `claude-mythos-5-2`. The same pair of choices applies to a Claude Fable 5.2 executor: it too needs Claude Fable 5.2 or Claude Mythos 5.2 as its advisor.